Shipping labels at a bakery wholesaler carry a delivery date, a delivery time, or a full timestamp. Since all three are strings, the developer factored `"type": "string"` out and placed it beside the list of alternatives. The Claude API rejected the schema with a 400 error.

In structured outputs, where Claude's reply conforms to a JSON schema, `anyOf` cannot share a schema object with keywords such as `type` or `properties`. Those keywords belong inside the individual branches. Annotations such as `title` and `description` are fine next to `anyOf`, so they stay where they were:

```json
{
  "title": "Delivery",
  "description": "When the order should arrive",
  "anyOf": [
    { "type": "string", "format": "date" },
    { "type": "string", "format": "time" },
    { "type": "string", "format": "date-time" }
  ]
}
```

The restriction covers strict tools too, and some rules and limits differ on Claude 5.5 and earlier models.